A graduate student has a raw single-cell sequencing file and needs to remove poor-quality cells, then show her adviser what was dropped. Anthropic's Claude for Life Science Teams page gives an example prompt for this, using the scRNA-qc skill for quality control (QC):

```
Use the scRNA-qc skill to perform QC and filtering on my raw_feature_matrix.h5 file. Apply standard filtering thresholds: min 200 genes per cell, max 6,000 genes per cell, max 15% mitochondrial content. Generate an HTML QC report with UMAP visualization, filtered h5ad file, and metrics CSV showing cells retained vs filtered.
```

The prompt names the skill and the raw .h5 feature matrix, then sets three thresholds: minimum genes per cell, maximum genes per cell and maximum mitochondrial content. It requests three outputs: an HTML QC report with a UMAP visualization, a filtered h5ad file, and a metrics CSV. The CSV of cells retained versus filtered answers her adviser's question.